**Worked example: a charge point that delivers no energy**

Suppose an electric vehicle (EV) charging operator has set up the Monta plugin for Claude, which works through the Monta API, and suspects that one charge point is delivering no energy. One possible sequence uses four of the plugin's commands.

The operator begins with the overall picture:

```
/charges
```

This shows recent Monta charging sessions for a period, along with a summary of energy, revenue and failures.

Next comes a look across the equipment:

```
/charge-points
```

The command lists charge points and their current state. Filtering is optional, and the available filters are site, team and state.

With a suspect identified, the operator switches to the singular command:

```
/charge-point
```

Its deep dive covers one charge point's status, connectors, recent charges, statistics and logs.

The last step asks for a cause:

```
/diagnose
```

Here the plugin asks Monta AI why the charge point is failing, based on that unit's recent failed and zero-energy charges.

Two of the plugin's skills address the same situation. The monta-charger-troubleshooting skill also finds out why a charge point is failing by asking Monta AI about it. It is meant for questions about why a charger, charge point or charging station fails, won't charge, keeps stopping or delivers no energy. The monta-charging-operations skill supplies step-by-step workflows for operators who use Monta, including investigating a failed, stuck or zero-kWh (zero kilowatt-hour) charge and checking why a charger is offline or in error.